**Final re-run: the lineup**

The final re-run of a measured latency search on a Claude API workload is one fresh full pass over an eval. Its lineup is the baseline (the current setup), both chosen results, and at most two tied configurations for each result. A search that set some eval tasks aside runs this pass on those tasks. With three configurations tied to one result, for example, only two of them join the pass.